An operations manager, Hana, notices that long unattended remote sessions pile up denied tool calls. She wants to know whether a rule is blocking them or whether the prompts simply go unanswered.

The Compliance API's "Retrieve remote session messages" endpoint (`GET /v1/compliance/apps/sessions/remote/{claude_remote_session_id}/messages`) gives the cause in `reason`, on Control blocks (`type: "control"`) with `subtype` `permission_response`, which are answers to permission requests:

- `expired`: nobody answered in time.
- `no_user_present`: nobody was there to ask.
- `error`: the request could not be shown or answered.
- `policy`: a rule or setting refused the call.
- `stopped`: the turn was stopped.
- `other`.

Grouping denials by this field separates `policy` refusals from `expired` and `no_user_present` ones. The field is null on an allow and also when the cause is not known, and more values may be added.